**Q: Skeptic here. "92% to 97% after a prompt audit" on Claude Opus 5 sounds like noise from a small test. Is it?**

The set was small, 44 support tickets across six system prompts, but Anthropic reported a 95% confidence interval of 3 to 8 points for that gain, so the interval stays above zero.

Read the cost figures against the right baseline. In that August 2026 evaluation, prompts written for Claude Opus 4.8 cost 36% more per ticket when run unchanged on Claude Opus 5, and accuracy did not move. Auditing those prompts, meaning removing instructions aimed at the older model, then lowered cost by 14%. That 14% is relative to Claude Opus 5 before the audit, not to the original Claude Opus 4.8 cost.